# Deciding whether to apply srt's Windows profile grant

Anthropic Sandbox Runtime (srt) on Windows (alpha) can grant sandboxed commands read access to listed directories of your user profile. These questions settle whether to apply that grant and what to add to it.

**Does more than one person have an account on the computer?**
If so, the srt README says not to apply the grant. The sandbox account and the sandbox group exist once per machine, not once per user, and the read grant goes to the group. After any user's profile is granted, any local user who can use the sandbox can start a sandboxed command that reads that profile's listed directories: per-user tools, the listed configuration files, and directories added with `--include`.

**Is srt not yet installed on that shared computer?**
Install with `--skip-profile-grant`, or set `skipProfileGrant: true`. The sandbox works without the grant.

**Is the grant already in place there?**
Remove it, with your sandbox sessions and commands closed:

```
srt-win profile forget
```

**Are there write grants kept on project roots?**
They have similar exposure. Another user's sandboxed session can read a kept root, although it cannot write to it.

**If you do apply the grant, does each application's data need an exclusion?**
No. An exclusion keeps a path out of the grant, and srt's list covers known stores. `AppData` holds the data of every application you run, but an application's directory there becomes readable only when the list of readable directories names it or you add it. An exclusion matters only for a store that lies inside a readable directory.